**Q: An MCP server I connected to Claude Code wants me to sign in again. I was about to run /login. Right command?**

No, the command for this case is `/mcp`. When an MCP (Model Context Protocol) server needs a fresh sign-in or an extra scope, meaning an additional permission, Claude Code tells you to re-authenticate with `/mcp`. You will see one of these authentication errors:

```
MCP server "<name>" needs you to sign in again (run /mcp to re-authenticate)
MCP server "<name>" needs additional permissions (scope: "<scope>") — run /mcp to re-authenticate
```

The `<name>` placeholder identifies the affected server. In the second message, `<scope>` shows which permission the server is asking for. Run `/mcp` inside Claude Code for either one.